End of term at a coding bootcamp means clearing out student workspaces, and the bulk removal script is being told to slow down although it sends nowhere near 600 calls a minute.

Deletes in the Claude Compliance API can hit a limit that reads never touch. Each parent organization has a separate delete budget, and deleting a project or a file in the new projects experience can exhaust it. The result is a 429, the same status that the shared 600-requests-per-minute limit gives, but the two budgets are distinct. A low overall request count therefore does not rule out throttling.

The script should treat the response as a rate limit: pause for the seconds given in `retry-after`, then resend the delete, such as `DELETE /v1/compliance/apps/projects/{project_id}`. If the header is absent, it should back off exponentially from 1 second, doubling up to 60 seconds.